# Code review: a terminal approval prompt for the TypeScript Agent SDK

The submitted callback, where `askUser` is the application's own prompt helper:

```typescript
const canUseTool: CanUseTool = async (toolName, input, options) => {
  const choice = await askUser(toolName, input, {
    choices: ["once", "always", "deny"],
    preselected: "once",
  });
  if (choice === "deny") return { behavior: "deny", message: "Declined" };
  return { behavior: "allow", updatedPermissions: options.suggestions };
};
```

**The shape is correct.** `CanUseTool` takes `toolName: string`, `input: Record<string, unknown>` and an `options` object, and resolves to `PermissionResult | null`. Three options are always present: `signal`, `toolUseID` and `requestId`. This code ignores `signal`, the `AbortSignal` that fires when the operation should be aborted. Pass it to `askUser`.

**"Once" is not once.** `suggestions` holds permission updates that prevent repeat prompts for the tool. For Bash, one of them can target the `localSettings` destination, and returning it writes a rule into `.claude/settings.local.json` that lasts across sessions. Return `suggestions` only for "always".

**`suppressAlwaysAllowRule` is ignored.** When it is `true`, the request must not show a persistent always-allow choice.

**`defaultToNo` is ignored.** When it is `true`, one accidental keypress must not approve the call. The prompt should open on decline, with approve not pre-selected and no single-key approve shortcut. Both flags need Agent SDK v0.3.268 or later.

Revised body:

```typescript
const choice = await askUser(toolName, input, {
  choices: options.suppressAlwaysAllowRule
    ? ["once", "deny"]
    : ["once", "always", "deny"],
  preselected: options.defaultToNo ? "deny" : "once",
  oneKeyApprove: !options.defaultToNo,
  signal: options.signal,
});
if (choice === "deny") return { behavior: "deny", message: "Declined" };
if (choice === "always") {
  return { behavior: "allow", updatedPermissions: options.suggestions };
}
return { behavior: "allow" };
```